**Four common mistakes when Claude seems to overwork**

**Mistake 1: carrying thoroughness prompts forward to Claude Opus 4.6.** Phrases written to push older models into using tools now backfire. Tools that used to undertrigger will likely trigger appropriately on this model, and "If in doubt, use [tool]" leads to overtriggering. Replace a blanket rule like "Default to using [tool]" with a targeted one like "Use [tool] when it would enhance your understanding of the problem." Lowering the `effort` parameter, which guides thinking depth, is the fallback.

**Mistake 2: treating all of Claude Opus 4.6's exploration as waste.** Its heavier upfront investigation, strongest at higher `effort`, often makes results better. Act when the side effects hurt: unprompted context gathering, parallel research threads, inflated thinking tokens, slow responses. Then lower `effort` or constrain the reasoning directly:

```text
When you're deciding how to approach a problem, choose an approach and commit to it.
Avoid revisiting decisions unless you encounter new information that directly
contradicts your reasoning. If you're weighing two approaches, pick one and see it
through. You can always course-correct later if the chosen approach fails.
```

**Mistake 3: overlooking the system prompt's size.** A large or complex system prompt can itself make Claude think more often than intended. One remedy is to state when thinking is worthwhile, for example that it adds latency, suits multistep problems, and that Claude should respond directly when in doubt.

**Mistake 4: assuming that remedy suits every model.** For some models, effort is the stronger control. With Claude Sonnet 5.6, start at `low` effort, and bring in the prompt Anthropic tested on that model only when you need thinking reduced further.